**We bought a big batch of Claude API credits for a project that got cancelled. I assumed they'd last indefinitely. If they don't, can we get a refund or an extension?**

Unfortunately, neither is possible, and the credits don't last indefinitely. Credits purchased in the Claude Console are subject to Anthropic's Credit Terms. They expire one year from the purchase date, the expiration date can't be extended, and all credit purchases are non-refundable. Until they expire, you can spend them on API access, playground usage, or Claude Code, so another project could use the balance. Credits that do expire show up in the Invoice history on the Console Billing page.